**Getting back to a helper that already finished**

While auditing a codebase with Claude Code, Hana had Claude hand the dependency review to a subagent, a helper agent that works on part of the job. It finished an hour ago and dropped off the list. Now she has a follow-up question for it, and she has restarted Claude Code since then.

She does not need to launch a new review. Claude Code 2.1.319 (November 6, 2026) added a row called "Earlier in this session" to the `/tasks` command. That row lists the subagents that have finished.

```
/tasks
```

Hana opens "Earlier in this session", picks the dependency reviewer, reopens it and sends her message. This works even after a subagent has left the list, and it works after a restart.